# Worked example: a stock-price tool inside a Message Batch request

A developer wants to batch market questions through Claude Platform's beta Create a Message Batch endpoint (`POST /v1/messages/batches`) and let the model ask for prices. She uses a client tool, meaning a tool that her own code runs. It goes in the `tools` array of each request's `params`, with a `name`, a `description` and an `input_schema`:

```json
{
  "requests": [
    {
      "custom_id": "sp500-question",
      "params": {
        "model": "claude-opus-5-5",
        "max_tokens": 1024,
        "messages": [{"role": "user", "content": "What's the S&P 500 at today?"}],
        "tools": [
          {
            "name": "get_stock_price",
            "description": "Get the current stock price for a given ticker symbol.",
            "input_schema": {
              "type": "object",
              "properties": {
                "ticker": {
                  "type": "string",
                  "description": "The stock ticker symbol, e.g. AAPL for Apple Inc."
                }
              },
              "required": ["ticker"]
            }
          }
        ]
      }
    }
  ]
}
```

Once processing ends, the batch object's `results_url` points to a `.jsonl` file of results. Their order may differ from the order of her requests, so she finds this one by its `custom_id`, `sp500-question`. The response from `claude-opus-5-5` might contain this content block:

```json
{
  "type": "tool_use",
  "id": "toolu_01D7FLrfh4GYq7yT1ULFeyMV",
  "name": "get_stock_price",
  "input": { "ticker": "^GSPC" }
}
```

Her code calls `get_stock_price` with `{"ticker": "^GSPC"}` and sends the answer back in a subsequent `user` message:

```json
{
  "type": "tool_result",
  "tool_use_id": "toolu_01D7FLrfh4GYq7yT1ULFeyMV",
  "content": "259.75 USD"
}
```

Two identifiers are at work here. The `custom_id` links a result to its request, while `tool_use_id` repeats the `id` of the `tool_use` block and links the price to the call that asked for it.